Trying to reconstruct what an agent did on Tuesday, a support engineer opens the policy ledger and finds grants, dispatches and proof results, but no list of the tools it called.

The openshell-policy reference in anthropics/claude-quickstarts does not record tool calls. Its `state/ledger.jsonl` holds decisions, grants, promotions, shrinks and dispatches, with proof results and policy digests. Tool calls are on the record elsewhere, in the Claude Managed Agents session's event stream, as `agent.tool_use` events that carry `evaluated_permission`.

To put the picture together, the engineer joins the ledger, the OCSF records of NVIDIA OpenShell's network decisions and the session transcript by session id. The architecture document notes that joining Managed Agents events to OCSF per tool call is not yet possible, so the match is at session level.